**If oncall-kit's weather routine stays silent most of the time, how would I audit why it did or didn't post?**

Through the cycle log and the stored report. In the fictional `weather-week.md` example in anthropics/oncall-kit, the weather routine, which posts status updates to a checkout on-call channel, logs every skip with its reason, such as "channel picture current". Each judgment call also leaves a flag in the stored report. The example names three: the hold on an improving mood until a confirming cycle, the data-gap floor that keeps the mood from improving when a signal is missing, and the backlog discount for metrics still elevated from an earlier spike.

Those flags can drive posts too: the Wed 09:40 update fires off the `backlog_discount_applied=true` flag. The example counts six posts in a week with a live incident.